**Where to look first after a lost API connection**

Troubleshooting a lost connection between Claude Code and the Anthropic API starts with the proxy or gateway if there is one, and with the VPN or firewall if there is not. That advice was written into an error message on October 26, 2026, in release 2.1.311. Users on Foundry, Vertex and Bedrock saw no change. The message that carries the advice is the "Connection dropped" API error.